Domain for Anything by WeInc, listed in the Claude marketplace, does more than point a domain at pages such as a Notion page or a Linktree. It can also put a page made in Claude, or a WeInc website, on the user's own domain. The WeInc website case carries a condition: placing a WeInc website on one's own domain is part of WeInc's Starter offering.